**Message threads in the Claude Messages API**

An ordinary Messages API conversation travels in full on every turn. The client uploads all earlier messages again, and the API validates and tokenizes the whole history again. A message thread changes this by holding the conversation on the server for a short time. The client supplies the full conversation, the system prompt and the tools once. From then on, a request carries the new messages and the `id` of the previous response, and the API reassembles the conversation before it calls the model.

Most of the upload, validation and tokenization work then covers only the latest turn. Requests shrink, and time to first token stays lower and steadier while the conversation lengthens. Long agent loops gain the most.

The feature is in beta. A request opts in with the `thread` parameter and the beta header `message-threads-2026-08-12`, and what comes back is the usual message. The beta runs on the Claude API, Claude Platform on AWS, Claude Models on Google Cloud (Anthropic managed) and Microsoft Foundry.

Twenty models accept message threads:

| Family | Model IDs |
| --- | --- |
| Fable | claude-fable-5-2, claude-fable-5-1, claude-fable-5 |
| Mythos | claude-mythos-5-2, claude-mythos-5-1, claude-mythos-5, claude-mythos-preview |
| Opus | claude-opus-5-6, claude-opus-5-5, claude-opus-5, claude-opus-4-8, claude-opus-4-7, claude-opus-4-6, claude-opus-4-5-20251101 |
| Sonnet | claude-sonnet-5-6, claude-sonnet-5-5, claude-sonnet-5, claude-sonnet-4-6 |
| Haiku | claude-haiku-5-5, claude-haiku-4-5-20251001 |

Claude Managed Agents has a feature called session threads. Despite the shared word, session threads and message threads are separate features.